At the end of each month, Lucía sends the owner of a language school a short summary of the school's YouTube channel. She wants one quick step that gathers the headline numbers and the recent best performers.

With the Windsor.ai for YouTube & Video plugin, made by Windsor.ai and available in the Claude marketplace, that step is a command she runs in Claude:

```
/channel-report
```

The /channel-report command produces a YouTube channel report containing views, watch time, subscribers gained and lost, and the top videos of the last 30 days. That 30-day span suits a monthly summary like Lucía's, although she should note that it counts back 30 days and is not defined as a calendar month. The plugin is read-only and draws its analytics through Windsor.ai, so running the command reports on the channel without changing it.